**What the Claude desktop app bundles**

The Claude desktop app comes with Claude Code included. Because of that, its Code tab works without Node.js and without the Claude Code CLI (the command-line version) being installed. The bundling does not extend to your terminal, however. To type `claude` at a shell prompt, you have to install the CLI as a separate step.